**How to tune and observe a cloud run of the Long-Horizon Coding Agent Demo**

These steps follow the ONBOARDING.md guide of `anthropics/riv2025-long-horizon-coding-agent-demo`, the archived AWS re:Invent 2025 demo whose agent runs on AWS Bedrock AgentCore.

**1. Choose the optional settings.** For pacing, `PUSH_INTERVAL_SECONDS` controls how often commits are pushed (300 by default), `SCREENSHOT_INTERVAL_SECONDS` controls screenshot capture, and `SESSION_DURATION_HOURS` sets the maximum session length. `DEFAULT_MODEL` overrides the model ID. For visibility, set `CLAUDE_CODE_ENABLE_TELEMETRY` to `1` for OpenTelemetry (OTEL) telemetry and `AGENT_OBSERVABILITY_ENABLED` to `true` for AgentCore observability.

**2. Put any new variable in two Makefile targets.** Add it to both `launch` and `update-runtime-env`. The second target replaces the runtime's entire set of environment variables, so anything it omits disappears silently. That behavior produced the failures in issues #5–#13.

**3. Apply the change.**

```bash
make update-runtime-env
```

**4. Log with the `logging` module.** CloudWatch does not capture `print()` output when the code runs in AgentCore. Only output from Python's `logging` module arrives there, through OTEL auto-instrumentation. `bedrock_entrypoint.py` sets this up as follows:

```python
logging.basicConfig(level=logging.INFO, format='%(asctime)s [%(name)s] %(levelname)s %(message)s')
logger = logging.getLogger("agent.entrypoint")
# Use: logger.info("...") NOT print("...")
```

**5. Filter on the logger name.** The string `agent.entrypoint` appears in CloudWatch events, and the guide's monitoring commands use it to pick out the relevant entries.